Batch API requests on Claude Platform are 50% off, while prompt caching reads cost a share of the base input price that varies by model: Claude Mythos 5 charges $1 per million tokens for a cache read against $10 for input, or 10%, and Claude Mythos 5.2 charges 2.5%. A developer comparing such discounts and caching rates across models finds them in the full price list, which is the Pricing page at https://platform.claude.com/docs/en/about-claude/pricing.